**Q: Halfway through an ordinary agent run, right after a tool call, Claude Fable 5.1 stops with a refusal. Nothing in my prompts is sensitive. Could the tool results be responsible?**

They could. Look for base64, the encoding that represents data as long strings of text characters. Tools that return base64-encoded data into Claude Fable 5.1's context can trigger false positives from its safety classifiers, meaning a benign request gets blocked. The response then carries `stop_reason: "refusal"`.

Removing those tools is the recommended fix. Go through what each tool sends back to the model and take out the ones that return base64. If none do, consider the other two situations that make false positives more likely on Claude Fable 5.1: compile-check phrasing and lesser-known programming languages.